A construction site app collects long end-of-day notes from foremen. The product owner asks for a condensed version for the office, a Spanish version for part of the crew, and a box where apprentices can ask things like what a lintel is. The developer assumes each feature needs its own function for Claude to call.

None of them does. Summarization, translation and general-knowledge questions are tasks that Claude can handle from training alone. Tool use on the Claude API, where Claude emits a structured request and waits for code to run it, is meant for work the model can't do from text. Adding it here would only insert a tool round trip.

Each feature becomes a plain request with no `tools` array: the notes or the question go in the user message, and the app displays Claude's reply. Fetching today's weather for the site would need a tool.